**Q: Could someone paste a complete curl command for pulling a workspace's rate limits on Claude Platform on AWS? I keep finding bits and pieces.**

Here is the whole List Workspace Rate Limits request for Claude Platform on AWS:

```bash
curl https://aws-external-anthropic.$AWS_REGION.api.aws/v1/organizations/workspaces/$WORKSPACE_ID/rate_limits \
    -H 'anthropic-version: 2026-10-21' \
    --aws-sigv4 "aws:amz:$AWS_REGION:aws-external-anthropic" \
    --user "$AWS_ACCESS_KEY_ID:$AWS_SECRET_ACCESS_KEY" \
    -H "x-amz-security-token: $AWS_SESSION_TOKEN" \
    -H "anthropic-workspace-id: $ANTHROPIC_AWS_WORKSPACE_ID"
```

Set six variables first: `AWS_REGION`, `WORKSPACE_ID`, `AWS_ACCESS_KEY_ID`, `AWS_SECRET_ACCESS_KEY`, `AWS_SESSION_TOKEN` and `ANTHROPIC_AWS_WORKSPACE_ID`. The `--aws-sigv4` and `--user` options sign the request with AWS SigV4, so the command contains no Anthropic API key. As written, it returns only the groups and limiter types that have a workspace-level override. The query parameter `include_inherited=true` also lists the values that the workspace inherits from the organization.